**`resource` and the access token's audience in Claude Managed Agents grants**

The `resource` parameter arrives in the token request that Anthropic sends to an OAuth authorization server, and it carries the value from the MCP server's protected resource metadata. It travels beside a workload authorization grant, a short-lived JWT that identifies a Claude Managed Agents agent and its organization. Once the grant passes every verification check, the authorization server returns a bearer access token and restricts that token's audience to the `resource` value. Workload authorization grants are in beta and available by request.